# Anatomy of a Custom Skill: applying-brand-guidelines

Anthropic's Claude Skills Cookbook describes Skills as organized packages of instructions, executable code and resources that Claude can discover and load dynamically for specific tasks. One example of a custom skill in the anthropics/claude-cookbooks GitHub repository is applying-brand-guidelines, defined in `skills/custom_skills/applying-brand-guidelines/SKILL.md`. Its purpose is to give generated documents consistent corporate branding and styling across colors, fonts, layouts and messaging. The brand it encodes belongs to Acme Corporation, a made-up technology solutions company with the tagline "Innovation Through Excellence".

## The frontmatter

The file begins with YAML frontmatter, a small block of metadata fenced by `---` lines. It carries two fields, a name and a description:

```yaml
---
name: applying-brand-guidelines
description: This skill applies consistent corporate branding and styling to all generated documents including colors, fonts, layouts, and messaging
---
```

Everything after the closing `---` is Markdown instruction text.

## The body

The instructions are arranged under eight headings. Brand Identity names the company. Visual Standards covers the color palette, typography and logo usage. Document Standards gives rules for each file format. Content Guidelines deals with tone of voice, standard phrases and data presentation. Quality Standards, Application Instructions, Scripts and Notes complete the file.

## The scripts

Under the Scripts heading, two Python files are listed with one line each. `apply_brand.py` automatically applies brand formatting to documents. `validate_brand.py` checks documents for brand compliance. The first changes a document's formatting, and the second tests a document against the brand.